Skills in Claude Code have a context cost, and some may rarely be used. To decide which ones to turn off, you can view each skill's cost in context next to its usage frequency. That view comes from `/skill-doctor`, which is available from Claude Code v2.1.252 onward and depends on feature-flag fetching.